Lists may be absent from an answer that would benefit from them when the prompt contains a rule discouraging bullets or numbered items, for example as part of a passage meant to minimize Markdown. This deserves attention on Claude Sonnet 5.6, a model that adheres very closely to formatting instructions. Deleting the anti-list rules is the recommended step whenever list output is wanted from it.